**Running one claimed session per container in Python**

A container that serves exactly one Claude Managed Agents (beta) session on your own infrastructure needs no credential on its Python client: the per-session work secret, read from `ANTHROPIC_WORK_SECRET`, does the authenticating. It does need to turn stop signals into cancellation. The pattern wraps `EnvironmentWorker(...).handle_item()` in an asyncio task, points both signal handlers at `task.cancel`, and awaits the task under `contextlib.suppress`.

```python
import asyncio, contextlib, signal
from anthropic import AsyncAnthropic
from anthropic.lib.environments import EnvironmentWorker


async def main() -> None:
    async with AsyncAnthropic() as client:  # the worker uses the work secret
        worker = EnvironmentWorker(client, workdir="/workspace")
        task = asyncio.create_task(worker.handle_item())
        loop = asyncio.get_running_loop()
        loop.add_signal_handler(signal.SIGTERM, task.cancel)
        loop.add_signal_handler(signal.SIGINT, task.cancel)
        with contextlib.suppress(asyncio.CancelledError):
            await task


asyncio.run(main())
```